The maintainer of an open-source chat widget has just added "upload once, ask many times" support for attachments sent to Claude. Her README has a table of what each integration is and isn't eligible for, and the new row has an empty cell under HIPAA, the US health privacy law.

Her feature is built on the Files API, which stores an upload and returns a `file_id` that Messages API requests can cite in place of the content. The cell should read "Not eligible": the Files API is not eligible for HIPAA. That status applies to the `/v1/files` endpoint, and it holds even though the Files API is stable and available on every model.

The neighboring cell gets the same answer. The Files API isn't eligible for zero data retention either, and files stay stored until someone explicitly deletes them or they reach their configured expiration.